The negotiation playbook in the SaaS example for the contract-review skill of Anthropic's Small Business plugin is a table with three columns: Flag, Ask and Framing. Each row names a flagged clause, states the change to request, and supplies a line to say to the vendor. For the liability cap, the framing is "We handle client data — we need the liability cap to reflect actual risk." The other rows cover the auto-renewal window, the data license and the termination cure period.